**Python: how do I look up a single Claude model's details when I already have its ID?**

Call `client.models.retrieve` in the Anthropic Python SDK and pass the model ID. The method queries the Claude Models API and returns an object holding that one model's metadata.

```python
m = client.models.retrieve("claude-opus-4-8")
m.id             # "claude-opus-4-8"
m.display_name   # "Claude Opus 4.8"
```

The `id` attribute holds the identifier, here `"claude-opus-4-8"`, while `display_name` holds the readable name, `"Claude Opus 4.8"`. That object also carries `max_input_tokens` (the context window), `max_tokens` (the maximum output tokens) and `capabilities` (feature support). Read all of them with dot notation, since they are typed attributes.